An IT administrator rolling out Claude Code through a company gateway worries that staff might save a login for the wrong account, and that signing out might leave a session alive on the gateway. Claude Code 2.1.275 addressed both points for the Claude apps gateway. It added the signed-in account to gateway sign-in: when the gateway names the account, the user confirms it before the credential is saved, and the `/status` command shows it afterward. The same version updated `/logout` for gateway sign-ins so that it also ends the session on the gateway. That second behavior has a condition: it applies to gateways that advertise token revocation. To check a machine, the administrator can run `/status` and read which account appears.